A calendar assistant learns the user's timezone only after the session has started, when the phone reports it. The developer wants the agent to have that fact for the rest of the conversation. In Claude Managed Agents, a `system.message` event appends system-level context to a running session. With the Python SDK:

```python
client.beta.sessions.events.send(
    session.id,
    events=[
        {
            "type": "system.message",
            "content": [
                {"type": "text", "text": "The user's current timezone is America/New_York."},
            ],
        },
    ],
)
```

The first argument is the session ID, and `events` is a list holding one event whose `content` is a list of text items. The timezone applies to the accompanying turn and every later turn, and the agent's `system` prompt is not replaced. The agent's primary model has to support the event: Claude Haiku 5.5 does, Claude Sonnet 5 does not.